"Deployments" in the Claude Managed Agents beta API means scheduled deployments, the feature for recurring agent work. A deployment runs an agent according to a cron schedule, and each firing of that schedule creates a session. Ten successful firings thus yield ten sessions. The resource lives under `/v1/deployments` and its IDs carry the `depl_` prefix. Raw HTTP calls need the header below, which the SDK adds automatically for `client.beta.deployments.*` calls in Python and TypeScript.

```
anthropic-beta: managed-agents-2026-04-01
```